# Questions and Answers: Finding US Providers with Claude's NPI Registry Connector

**Can Claude find healthcare providers by specialty and location?**
Yes, with the NPI Registry connector, which searches the CMS NPPES registry of US providers identified by a National Provider Identifier (NPI). It helps with building networks, identifying referral partners and analyzing provider availability. One example prompt is "Find all cardiologists practicing in Boston, Massachusetts".

**Does it cover hospitals or only people?**
Both are covered. The registry contains millions of individual providers (NPI-1) and organizations (NPI-2), including physicians, nurses, therapists, hospitals, clinics and pharmacies. "Search for nurse practitioners in ZIP code 90210" targets individuals, while "Find all general acute care hospitals in New York" targets organizations.

**Who is it meant for?**
Healthcare recruiters can find providers by specialty and location and identify practice affiliations. Medical affairs teams can locate key opinion leaders and build physician networks. Health services researchers can study provider distribution and specialty availability by region. The connector also suits healthcare administrators, clinical research coordinators, healthcare IT developers and compliance officers.

**How does our organization get it on a Team or Enterprise plan?**
An organization owner goes to Admin settings > Connectors, clicks "Browse connectors", selects "NPI Registry" and clicks "Add to your team".

**Is a provider who appears in the results licensed?**
Not necessarily. An NPI record is not proof of a license, and its license numbers and states are provider-reported. The state licensing board can confirm whether a license is active.